**`x-claude-code-session-id` in LLM gateway logs**

The `x-claude-code-session-id` header groups requests by session in the logs of an LLM gateway that carries Claude Code traffic. Identifying the person is the job of a different piece of data: the credential on the request identifies the developer. An administrator finishing a rollout check looks in the gateway's logs for the test message just sent and can use both values there.